`code_execution` appeared at two levels of the `capabilities` object in the Claude Models API after the update of October 6, 2026, and the level decided the meaning. Nested as `capabilities.server_tools.code_execution`, it told whether a model accepts the code execution tool. At the top level, as `capabilities.code_execution`, it told whether code can call the other tools in the request. The endpoints involved were `GET /v1/models` and `GET /v1/models/{model_id}`.